Two friends are turning their meal-planning side project into a business. They have no company yet, no web address, nowhere to run the app and no way to charge customers. One of them wonders whether any Claude add-on touches on all of these chores.

The Stripe plugin's listing in the Claude plugin marketplace on claude.com names each of them. Its summary reads: "Accept payments and manage your business with Stripe. Build and debug integrations with help from the Docs. Set up hosting, domains, and databases. Incorporate your company with Stripe Atlas."

Matched against the founders' list, Stripe Atlas is the part the listing names for incorporating a company. Hosting, domains and databases cover the app's home and address. Accepting payments covers charging customers, and the Docs are the help offered for building and debugging the integration.